`STATES.md`, kept in the fraud-detection skill of `anthropics/healthcare`, records three Medicaid policy addresses that had moved or died. Alaska's manuals.medicaidalaska.com returned NXDOMAIN, a DNS answer meaning the name does not exist, and its content had moved to the DHSS extranet. West Virginia's old dhhr.wv.gov/bms paths were dead, with the policy manuals located at bms.wv.gov. Nevada's dhcfp.nv.gov issues a 301 redirect to nevadamedicaid.nv.gov.